**Two coworkers gave me different advice on moving an agent out of the Claude Console. One says to copy a request, the other says to copy IDs. Who's right?**

Both are, because the Claude Console offers two routes for Claude Managed Agents (beta). While you configure an agent, Console displays the equivalent API request, and you can copy that request into your code once you're satisfied with the setup. Alternatively, when the agent works as expected, copy its agent ID and the environment ID from Console and reference them when creating sessions. The second route looks like this in Python:

```python
session = client.beta.sessions.create(
    agent="agent_01J8XkN5uT3vHpLqRfWdY2",
    environment_id="env_01K2mPsT7hNwR4jXuLvCqD8",
    title="My first session",
)
```

The first route puts the agent's configuration into your code as a request. The second points your code at the agent you already built.